**Q: I've listed the ways my MCP tool can fail. What's the pattern for handling each one in the Python SDK?**

In version 2 of the MCP Python SDK, each problem on your list needs two additions to the tool's function:

1. A check that detects the problem, such as an `if` statement.
2. A `raise ToolError(...)` line with your error message inside the parentheses.

The `raise ToolError(...)` line stops the function and sends the message to Claude. Here is the pair for a wrong room ID in a booking tool:

```python
if response.status_code == 404:  # the check
    raise ToolError(
        f"No room has the ID {room_id}. "
        "Call find_available_rooms to look up the room's ID."
    )
```

Repeat the pattern for every problem the tool can run into.